A graduate student studying conversation patterns has captured sound from a Zoom call on Windows as a buffer of bytes. His analysis software asks him to describe the encoding before it will read the file.

The Windows Meeting SDK reference in the Zoom plugin, kept in Anthropic's knowledge-work-plugins repository, supplies the answers. Raw audio from the Zoom Meeting SDK is PCM, meaning raw and uncompressed. The bit depth is 16-bit, and the byte order is little-endian. Audio is either mono (1 channel) or stereo (2 channels). The sample rate is given as 32000 Hz, marked as typical.

Because that rate is only typical and two channel counts are possible, he can read both values from the data itself. `AudioRawData` has `GetSampleRate()`, which returns the rate in Hz, and `GetChannelNum()`, which returns the number of channels, both as `uint32_t`.